**Q: I'm planning a design Skill for Claude and don't know how to split up the content. Is there a worked layout I can borrow?**

Claude Academy's design example uses a main instruction file, design-elevation/SKILL.md, plus five reference files:

- DESIGN_INTERROGATION.md holds five levels of questions that Claude runs before delivering a design.
- TECHNIQUE_CATALOG.md lists 400+ visual techniques organized by what they achieve.
- REFERENCE_LIBRARY.md collects design exemplars, including Stripe, Linear, Airbnb, Bauhaus and Swiss Design.
- ELEVATION_PROTOCOL.md lays out an 8-phase refinement process, from foundation assessment to uniqueness confirmation.
- DESIGN_PHILOSOPHY.md sets principles for balancing expertise with restraint.

SKILL.md defines when and how the Skill activates. Claude generated all six files from a user's description in conversation, which requires code execution and file creation to be on in Settings > Capabilities > Skills.